When a payments team adapts Anthropic's On-Call Kit, more carries over than the file layout: the README says the kit's resolution patterns also apply outside CI. As an illustration, the team's reference for card declines would include a block titled "proposing a ramp-down". A team writing that block can find the pattern already worked through in the kit's deploy rollout reference, `skills/triage/references/deploy-rollout.md`.